**Q: I'm adding Zoom video to a web app and want it inside an iframe. Does the Zoom plugin for Claude have anything on that?**

Yes. The Zoom plugin, a partner-built Claude plugin in Anthropic's knowledge-work-plugins GitHub repository, includes a use-case guide titled "Web SDK Embedding." It explains how to configure a web application to embed either the Zoom Meeting SDK or the Zoom Video SDK in an iframe, and it covers iframe setup, CORS headers and cross-origin requirements. Two of the plugin's skills are listed as the ones needed for this work: zoom-meeting-sdk (Web) and zoom-video-sdk (Web). Look for the file at `partner-built/zoom-plugin/skills/general/use-cases/web-sdk-embedding.md` in that repository.